**Why did my Managed Agents tool call vanish without an event?**

*I enabled async tools on a Claude Managed Agents session. The agent tried to call a tool, got an error, and my event stream shows no trace of it. Bug?*

That is expected in Managed Agents (beta header `managed-agents-2026-04-01`). With async tools, the agent works by starting scripts, and a script touches files, the network and credentials only by making tool calls. A tool that the agent invokes outside a script isn't executed and produces no event; the agent just receives an error. You get the same outcome when the agent or a script names a tool that the session lacks, for example one you removed. One case differs: a call to a tool on an MCP server that the API couldn't use fails as well, yet it can have events.